A staff engineer named Tomasz has been asked by a colleague whether hooking their support inbox up to a coding assistant could end up editing tickets or changing customer records. He wants a clear answer about what the connection is allowed to do. For the Intercom plugin for Claude Code, the access is read-only. The plugin reaches the workspace by connecting to Intercom's MCP server, and through that connection it gets read-only access to the workspace data. Tomasz can tell his colleague that the plugin reads from Intercom in order to search conversations, look up contacts and companies, analyze support patterns and build customer profiles, and that its access to workspace data does not extend to writing.